While reviewing a colleague's pull request, Idris notices that a call to look up an agent's saved-notes container has two header values left as TODO comments. He wants to fill them with values that match Anthropic's own examples.

The call goes to Retrieve a Memory Store, a beta endpoint of the Claude API at `GET /v1/memory_stores/{memory_store_id}`. A memory store is a named container for agent memories in Claude Managed Agents. Anthropic's example requests pair these two headers:

```
anthropic-version: 2026-10-21
anthropic-beta: agent-memory-2026-07-22
```

The same pair appears in the examples for api.anthropic.com, for Claude Platform on AWS and for Google Cloud (Anthropic managed). Idris points out in his review that the dates differ: `2026-10-21` is the `anthropic-version` value, while `2026-07-22` is part of the beta name `agent-memory-2026-07-22`.